**Q: Our security team keeps an allowlist of callback URLs on the authorization server behind our MCP connector. Which one should they add for Claude in Excel, PowerPoint, Word, and Outlook?**

Add this redirect URI exactly:

```
https://pivot.claude.ai/auth/gateway-callback
```

The authorization server for any connector that users sign in to from the Claude Office add-ins on a third-party platform (Amazon Bedrock, Vertex AI, Microsoft Foundry, or an LLM gateway) must accept it. This holds whether the remote MCP server is listed in `mcp_servers` or comes from the Enterprise Admin Console.